A session of the anthropics/commerce-agents merchant agent on Managed Agents needs an environment and a vault that holds the MCP server's credential. The platform pairs the vault entry with the manifest's server by URL. The session is created with a post to `/v1/sessions`, where `H` is a bash array of the API request headers:

```bash
curl -sS https://api.anthropic.com/v1/sessions "${H[@]}" -d '{"agent": "<AGENT_ID>",
  "environment_id": "<ENVIRONMENT_ID>", "vault_ids": ["<VAULT_ID>"]}'
```

After that, the business's portal posts `user.message` events to the session and reads its event stream.